To describe keys that are held together in a Claude Code shortcut, write the modifier names and the key with plus signs between them. Control with K becomes `ctrl+k`, and Shift with Tab becomes `shift+tab`. Holding both Control and Shift while pressing C stacks two modifiers: `ctrl+shift+c`. Option+P on macOS, which is Alt+P on other platforms, is written `meta+p`. These strings are the keys of a binding block in `~/.claude/keybindings.json`, as in this block that maps Ctrl+E to the external editor:

```json
{
  "bindings": [
    {
      "context": "Chat",
      "bindings": {
        "ctrl+e": "chat:externalEditor"
      }
    }
  ]
}
```